**Q: Must I type the environment key as a command-line argument every time I start an `ant` worker? Our hosts are configured entirely through env vars.**

No, environment variables cover both settings. The `ant` CLI worker for a `self_hosted` Claude Managed Agents environment (beta) has `--environment-id`, which names the environment to poll for work, and `--environment-key`, which authenticates the worker with that environment. The first flag also reads from `ANTHROPIC_ENVIRONMENT_ID` and the second from `ANTHROPIC_ENVIRONMENT_KEY`. You set these variables yourself on the worker host.

```bash
export ANTHROPIC_ENVIRONMENT_ID="<your environment ID>"
export ANTHROPIC_ENVIRONMENT_KEY="<your environment key>"
ant beta:worker poll
```

With the two variables in place, the command can leave out both flags.